Some breaks in the Anthropic Terraform provider escape automated comparison, so reviewers spend most of their effort on them. Everything that happens while talking to the API qualifies, from `Configure`, `Create`, `Read`, `Update`, `Delete` and `ImportState` down to the models' `json` tags and marshalling. So do regular expressions, custom validators and semantic equality whose limits no error message reveals, and `RequiresReplaceIf` or `ModifyPlan` conditions tied to particular values or a single field changing alone. Contents of files the provider reads, state upgraders, import parsing, sensitivity and version gates complete the list. REVIEW.md identifies these as blind spots of the `breaking-changes` CI job.